**Sharing context between Python queries without session IDs (Claude Agent SDK)**

A prompt such as "Now refactor it to use JWT" only makes sense if the agent remembers which module it analyzed earlier. In the Python Claude Agent SDK, that memory carries over when both prompts go through one client instance: the first `client.query()` call captures the session ID internally, the next continues that session, and you never set `resume`. After each query, `client.receive_response()` yields that query's messages. The class that provides this behavior is `ClaudeSDKClient`.

```python
await client.query("Now refactor it to use JWT")
async for message in client.receive_response():
    print(message)
```